An HR generalist at a logistics company has already traced how new hires are onboarded and found where the days go. Equipment orders wait for the badge request to finish, although neither depends on the other. She now wants to know what the improved version should look like. In Anthropic's Operations plugin, the process-optimization skill covers this in its third step, "Design Future State", which gives Claude five instructions:

- Eliminate unnecessary steps.
- Automate where possible.
- Reduce handoffs, the points where work passes between people.
- Parallelize independent steps.
- Add checkpoints (not gates).

The fourth instruction fits her case: because the equipment order and the badge request are independent, they can run at the same time. This step comes after mapping the current state and identifying waste, and before measuring impact.